**Q: I've been treating `sshHostAllowlist` in Claude Desktop on 3P as a network firewall, and assuming our app rules follow the session onto the remote machine. Is either true?**

Neither holds as you describe. `sshHostAllowlist` turns on SSH sessions in Code for the hosts you list. It does not limit network access.

The app's rules also don't necessarily carry over to the remote machine. If an SSH host has its own Claude Code managed settings, those replace the app's rules. The exception is when the host's managed settings set `parentSettingsBehavior` to `"merge"`. Check the Claude Code managed settings on each host you allow, and look for that value before you count on the app's rules there.